**Decision guide: which use of the Equity Research plugin fits the task**

The Equity Research plugin for Claude lists four uses on its marketplace page: Earnings Analysis, Initiating Coverage, Idea Generation, and Morning Note. Each comes with an example prompt, and the kind of task at hand indicates which one to start from.

**When a company's results need to be measured against expectations**, Earnings Analysis applies. Its example compares results with consensus estimates, the combined forecasts of analysts: "Analyze AAPL earnings results vs consensus estimates and highlight key takeaways".

**If the goal is a first report on a company**, Initiating Coverage is the matching use, since it concerns drafting an initiating coverage report.

**For a search across a sector with no company yet chosen**, Idea Generation fits. The example given is "Screen for high-conviction investment ideas in the enterprise software sector". That prompt names a sector, enterprise software, and asks for a screen, meaning a filtered search for candidates.

**To get a summary of what happened overnight**, Morning Note is the use to pick. The example reads "Generate a morning note summarizing overnight developments and key catalysts". It names neither a company nor a sector, and it asks for two things: overnight developments and key catalysts, which are events expected to move stock prices.